**Our cost reports get read and then nobody acts. How do I make the Claude Cowork version actionable?**

Do two things. In the prompt, ask Claude Cowork for the likely cause and the owning team of every anomaly, so each finding says where the spend came from and who to talk to about it. In the files you give Claude, include who owns what, such as a tag-to-team mapping like `tag-team-map.csv` in the working folder. When each anomaly has an owner attached, the cloud cost report reads as a to-do list rather than an FYI. The suggested prompt asks for "an owner and recommended action for every item."